**Q: I've done plenty of palette extraction from images. How does smb-onboard pick brand colors, by sampling the hero photo?**

It doesn't sample photos. For brand token extraction, meaning the colors and font that get reused in the owner's reports, the smb-onboard skill in Anthropic's Small Business plugin tells Claude to pull the two or three colors that actually recur across the site. Those usually appear in a header, a button, or a logo background. Claude also picks up any font-family declared in the page's own stylesheet. The skill limits extraction to what is structurally present in the site's own CSS or repeated markup, and it explicitly rules out inventing a palette from a single photo.